**Checklist, please: what do I clean up when a Claude Fable 5.2 agent stalls on routine steps out of excess caution?**

Work through these three items in the agent's memory, notes and instruction files:

1. Delete stale notes. Claude Fable 5.2 keeps obeying an old line such as "never retry", so remove it once it stops being relevant.
2. Name the routine steps that need no approval. A general nudge to act more freely is too vague, so list them.
3. Audit your validation steps. A condition like "stop and review at the first error" can block autonomous work, so remove or narrow the stopping conditions you don't need.

Apply the edits in new conversations, and leave your own confirmation step in place for risky or irreversible actions.